**A status line that sometimes fails to show**

Your chat app is meant to show whatever Claude says just before it waits on slow work, but on some turns nothing appears. With async tools on the Claude API this is a known limit, so a design that depends on that text will have gaps. The words Claude produces ahead of a call to the wait tool (`wait`) don't always arrive as a `text` block.